**Q: Is there a way to pull a list of memory stores into my Terraform configuration instead of looking them up by hand?**

The Anthropic Terraform provider has a data source for this, `anthropic_beta_bedrock_memory_stores`. It lists memory stores and returns them in `items`, a read-only Attributes List. Every argument is optional, so an empty block is a valid configuration:

```hcl
terraform {
  required_providers {
    anthropic = {
      source = "anthropics/anthropic"
    }
  }
}

data "anthropic_beta_bedrock_memory_stores" "stores" {}
```

`anthropics/anthropic` is the only official source address for the provider. A provider runs with access to your Anthropic credentials, and one installed from any other address could read them. The provider is in public beta, so Anthropic warns that breaking changes may require updates to your configuration.